After a refactor, a flight-status bot on the Claude API starts failing with a 400 error whenever it tries to unlock its rebooking ability mid-chat. The response has `error.details.error_code` set to `tool_reference_unresolved`.

The bot uses mid-conversation tool changes, a Messages API beta enabled by the `inline-tools-2026-09-15` or `mid-conversation-tool-changes-2026-07-01` header on models that support mid-conversation system messages, such as claude-opus-5-6. Its system message contains this block:

```json
{"type": "tool_addition", "tool": {"type": "tool_reference", "name": "rebook"}}
```

The refactor renamed the entry in `tools` to `rebook_flight`, so `rebook` matches nothing. Referencing a name that is not declared in `tools` returns a 400 error, and on the Claude API the error carries the `tool_reference_unresolved` code. Changing the reference's `name` to `rebook_flight` fixes the request and leaves the `tools` array as it was.